How many modules were judged PROVEN, PARTLY PROVEN or NOT PROVEN is reported as `v_proven`, `v_partly` and `v_not`. Critical and high security findings appear as `sec_crit` and `sec_high`. Comparing old and new behavior yields `eq_cases` (cases run), `eq_diff` (unapproved differences or missing outputs) and `eq_appr` (differences a person approved). Business rules give `rules` found, `p0` critical ones, and `rev_ok` or `rev_wrong` for those a person confirmed or marked wrong. All are usage counts sent by Code Modernization, a Claude Code plugin.